Kwame maintains a build pipeline that starts a brand-new container for each job and runs Claude Code inside it. A feature he uses daily on his workstation never shows up in the pipeline, and rerunning the job ten times makes no difference.

The cause is how Claude Code handles flag-gated features, the ones it turns on through feature flags fetched from Anthropic. A session that fetches the flags saves them on the machine, and the feature becomes available at the next start there. Kwame's workstation keeps those saved flags. His containers don't, because each begins without anything an earlier session saved.

In a CI container, or any other clean environment without previously saved flags, every Claude Code run is a first session, so a flag-gated feature can be missing every time. Kwame stops rerunning jobs and treats such features as ones the pipeline can't count on.